# Worked Example: Classifying a Resume Screening Tool with `/ai-inventory`

The `/ai-inventory` skill in the ai-governance-legal plugin (GitHub repository anthropics/claude-for-legal) illustrates its EU AI Act register with a tool that filters inbound CVs against job criteria.

Step 2 of the classification walk-through asks what the tool does and whether its use case is regulated. The categories are tried in sequence: Article 5 prohibited practices, Annex III high-risk areas, GPAI (general-purpose AI), limited risk, and finally minimal risk. This tool matches under Annex III. In the skill's summary, which must be verified against the current text, the employment area covers recruitment, selection, promotion, termination, task allocation, monitoring and performance.

Claude is then told to write the tier and a one-sentence `tier_basis` naming the matching article or Annex entry, with its verification tag. The record sits under `systems:` and shows all sixteen fields:

```yaml
systems:
  - id: sys-001
    name: "Resume screening tool"
    owner: "HR / Jamie"
    description: "Filters inbound CVs against job criteria"
    status: in_production
    eu_nexus: true
    role: deployer
    role_basis: "We license from VendorX and deploy internally [verify against current AI Act text]"
    tier: high_risk
    tier_basis: "Annex III(4)(a) — employment, recruitment selection [verify against current AI Act text]"
    obligations_assessed: false
    obligations_note: "To assess: as deployer of a high-risk system — human oversight, input data quality, monitoring, record-keeping, informing workers, FRIA if public body/service — see Article 26 [verify against current AI Act text]"
    next_review: "2026-08-01"
    review_trigger: "on substantial modification or annually"
    created: "2026-05-11"
    updated: "2026-05-11"
```

Step 3, Recommendations, closes the walk-through with three offers. Claude can go through the tool's obligations in conversation rather than deriving them from a table. The user can run `/ai-governance-legal:aia-generation` for a full impact assessment. A next review date can also be added to the inventory.